Inside a Claude project, Claude does not draw on another project's memory, but memory does flow between a project and the user's non-project chats. Claude combines the project's own memory with memory from chats outside projects, and new memory saved to the project can be referenced outside it when memory is on. To isolate a project's memory, open the project's page, find Memory, and turn off "Use account memory." Memory availability on Team and Enterprise plans is up to owners.